The storage folder for Cowork can be changed in Claude Desktop's Settings. When you pick a new one, Claude Desktop copies your files into it. The old folder keeps everything it held, and any project with a folder there goes on using it. Don't delete the old folder as long as you need those projects.